**Q: Can Claude actually review an NDA for our in-house team, or does it just summarize? And who makes the call at the end?**

Claude can do the first read of a document such as an NDA, a vendor agreement, or a policy draft, measured against your team's own playbook of standard positions. It can quote the text behind each finding and say when it finds nothing on a point, which gives you something concrete to verify. That takes routine reading off your desk so more time goes to questions that need judgment. The decision still belongs to a lawyer. Where your playbook is silent on an issue, the position is yours to set.